**Q: Since programmatic tool calling saves so many tokens, I plan to use it for every tool my Claude agent has, including the ones a person currently signs off on. Any reason not to?**

Yes, there's a condition to check. With Programmatic Tool Calling (PTC) in the Claude API, Claude writes code that invokes tools inside the code execution environment, often in loops, without a round trip through the model for each invocation. One criterion for choosing PTC is therefore that the tools are safe for programmatic, repeated execution without human oversight. A tool that needs a person's sign-off doesn't meet that criterion. Reserve PTC for tools that do, ideally in workflows with large datasets, sequential dependencies or repeated calls across similar entities.